Fewer than two agent turns in a hundred ran past 16,384 tokens for any of three models Anthropic checked. Claude Fable 5.2 crossed that length most often, on 303 of its 17,750 turns (1.7%). Claude Opus 5.5 did so on 0.56% of turns and Claude Fable 5.1 on 0.46%. The counts come from Anthropic's internal repository-task benchmark with the per-turn output cap set at 128,000 tokens.